# Decision guide: Tunnels API or the Admin API tunnel endpoints

The Claude API has two sets of endpoints for tunnels. The answers below help in choosing between them and in setting up requests.

**Which set is the newer one?** The Tunnels API, whose endpoints sit under `/v1/tunnels`, supersedes the Admin API endpoints at `/v1/organizations/tunnels`. New code that targets the Tunnels API is written against the replacement rather than the superseded set.

**Does existing Admin API code stop working immediately?** No. The `/v1/organizations/tunnels` endpoints stay available during a migration window, which gives an existing integration time to move.

**How stable is the Tunnels API?** It is in research preview and may change without a deprecation period. A team adopting it should be ready to update its integration without a phase-out interval.

**What does a request have to carry?** The Tunnels API requires a beta header:

```
anthropic-beta: mcp-tunnels-2026-06-22
```

**What does a Tunnels API endpoint look like?** Archive Tunnel Certificate is one example. It removes a certificate from the set Anthropic trusts for a tunnel:

```
POST /v1/tunnels/{tunnel_id}/certificates/{certificate_id}/archive
```

It accepts these headers:

| Header | Type | Note |
|---|---|---|
| `anthropic-version` | string | optional |
| `anthropic-workspace-id` | string | optional |
| `anthropic-beta` | array of beta names | must include `mcp-tunnels-2026-06-22` for the Tunnels API |

The `anthropic-beta` header is typed as an optional array, yet the Tunnels API's requirement applies to this endpoint, so the beta name belongs on every archive request.